Bringing back a revoked or disabled customer-managed key (CMEK), whether by re-enabling it or by restoring Anthropic's access, doesn't rewind the interruption on Claude Platform. The CMEK is your own key, held in a key management service, that encrypts a workspace's data. Two effects remain afterward. Requests that failed while the key was unusable aren't retried, and retention periods have kept running throughout the gap.